Tomás manages a design agency that builds a separate Supabase backend for each client. He has lost track of which projects exist, wants to suspend one for a client on hiatus, and needs to see the price before starting a new one.

The Supabase connector in the Claude marketplace has tools for each step. For organizations it provides `list_organizations` and `get_organization`. For projects it provides `list_projects`, `get_project`, `create_project`, `pause_project`, `restore_project` and `get_project_url`. Two cost tools, `get_cost` and `confirm_cost`, sit alongside them. Tomás can have Claude list his projects, pause the idle one with `pause_project` and bring it back later with `restore_project`. For the new client, `get_cost` and `confirm_cost` handle the cost, `create_project` sets the project up, and `get_project_url` returns its address.